**Earlier setup file: signs and recovery**

An earlier setup file is the cause when an Enterprise Frontier Safeguards (EFS, beta) bucket has never passed **Test setup** and its roles have fixed names like `anthropic-efs-ingest`. Changing the roles won't get it through.

1. Delete the storage destination.
2. Redo **Connect storage** with a new bucket name and the dialog's file or values. With Terraform, work in a new folder and don't apply in the earlier one.
3. Afterward, remove the earlier roles if no other bucket uses them, and then you can delete the unused bucket.